Hiroshi works on a laptop whose drive is often nearly full. He once went looking for the record of an afternoon's session and found nothing, with no message at the time to tell him that anything had gone wrong.

Claude Code 2.1.217 added warnings for this situation instead of losing transcripts silently. A warning now appears when transcript writes are failing, with a full disk as one example. Another appears when session saving is off because of an inherited environment variable, one that Claude Code picked up from the environment it was started in. With either warning, Hiroshi learns of the problem while the session is still open.

The same release moved a different notice: the login-expiry warning in Claude Code now appears 3 days before expiry, where it previously appeared 5 days before.